**How many tag values fit in one filter?**

Twenty project tag values is the most that a single Usage and Cost Analytics API request can filter by, counted in total across the request. Twelve values on one tag key plus nine on another makes 21, which fails with a `400` error, so send fewer each time. Breaking a limit on grouping by project or project tag fails with `400` too, and the message names that limit. These reports are in beta under the header `analytics-usage-cost-2026-08-24`.